Priya has just brought up a Claude apps gateway, the server defined by `gateway.yaml` that handles developer sign-in, routes inference and delivers policies by identity-provider group. She had hoped to finish the rollout from the server alone, by adding one more policy that tells every laptop where to log in.

That plan can't work for the login keys. The gateway cannot push them itself, because those keys are what tell Claude Code where the gateway is in the first place. Developer machines are pointed at the gateway through Claude Code's client-side managed settings instead. For the CLI, Priya deploys a `managed-settings.json` file to each device, typically through her MDM platform, containing `"forceLoginMethod": "gateway"` and `forceLoginGatewayUrl` set to her gateway's address. Those two keys route each developer's `/login` to the gateway.